**The `name` field of a `SkillVersion`**

`name`, in the `SkillVersion` object from the Claude API's Create Skill Version endpoint (`POST /v1/skills/{skill_id}/versions`), is the Skill's slug in kebab-case, and it is immutable. It was set when the Skill was created, taken from the `name` in the first upload's SKILL.md frontmatter or from that file's enclosing directory. Every later upload must resolve to the same value.